**Connecting an integration while the agent is running**

Arjun's operations console lets staff switch integrations on and off, such as a ticket tracker or a metrics service. Each integration is an MCP server, a program that supplies tools to the agent over the Model Context Protocol. His workaround has been to shut the agent down and start it again with a new configuration after every toggle.

The Claude Agent SDK for Python has offered runtime MCP server management since version 0.1.46. That release added two control methods, `add_mcp_server()` and `remove_mcp_server()`, along with a typed `McpServerStatus`. Arjun wires the "on" switch to `add_mcp_server()` and the "off" switch to `remove_mcp_server()`, so the set of servers changes at runtime. The `McpServerStatus` type gives his status panel typed server status to work with. He needs version 0.1.46 or later.